**What are you building, and why do you need higher limits?** is the field where a request for a higher monthly spend cap belongs. It is part of the Claude Console's **Request higher limits** form for Claude Models on Google Cloud (Anthropic managed). Requesting higher limits is the route both for raising the cap and for restoring paused access before the month ends. An organization with HIPAA readiness enabled, a zero data retention (ZDR) arrangement, or customer-managed encryption keys (CMEK) turned on can't use the form and contacts its Anthropic account representative or sales.